Twenty-four hours is how long a PDF sent by a person is kept before deletion, according to the Claude marketplace listing for a plugin that fills out government forms with Claude. The same listing says that the person's answers stay in the link the plugin provides, that the plugin costs nothing, and that no account is required. These terms belong to the Basic Docs plugin.